**An approval that outlived the code it approved**

A QA lead notices that a pull request got Claude's approval on Tuesday, received a large new commit on Wednesday, and still showed as approved in GitHub. She wants new code to need a fresh approval.

With Claude Approvals, Claude posts its approving review on one commit, and GitHub can continue to count that review until it's dismissed. Approvals normally asks GitHub to dismiss the review when it evaluates the next push, but GitHub can refuse, which can leave the old approval counting.

The safeguard is a GitHub setting. On branches that require approvals, the repository's administrator should turn on one of these:

- **Dismiss stale pull request approvals when new commits are pushed**
- **Require approval of the most recent reviewable push**